**Why a customer can still be charged just after disconnecting**

A request that started before a customer's connection ended runs to completion, and the customer pays for it. New customer-billed requests may also continue briefly, since they typically take up to about 10 seconds to stop. It makes no difference whether you or the customer ended the connection. Both behaviors describe how unlinking works in Linked billing on Claude Platform OAuth, which is in beta.